`gh pr review` is what the `review-pr` command in anthropics/claude-cookbooks uses to post a finished review to GitHub once the user confirms:

```
gh pr review $ARGUMENTS --body "YOUR_REVIEW_BODY" --approve|--request-changes|--comment
```

`$ARGUMENTS` is the pull request's number or URL, and `YOUR_REVIEW_BODY` is a placeholder for the review text. One flag is used, matching the user's choice: `--approve` for APPROVE, `--request-changes` for REQUEST_CHANGES, or `--comment` for COMMENT only.